An engineer at a software company is scoping a code-review bot that uses Claude on Amazon Bedrock. He wants to add Anthropic's enterprise safeguards, and before he spends a sprint on it he would like to know whether anything about the company's existing contracts could rule the project out.

One contract can. Enterprise Frontier Safeguards (EFS), in beta on Amazon Bedrock, is not currently available on that platform to an organization whose company has a Business Associate Agreement (BAA) with Anthropic. The condition is stated for the organization, so what matters is whether the company holds that agreement.

His first task is a question to whoever manages vendor contracts: does the company have a BAA with Anthropic? A yes means EFS on Bedrock is unavailable to them for now, and the work comes off the plan. A no means this particular limit doesn't apply to them.